**Q: What should go at the top of an analysis script that other people might reuse?**

For any SQL or Python code that may be reused, the `/validate-data` skill in Anthropic's Data Analyst plugin shows a sample docstring, a header comment describing the code. It records the analysis name, author, date, data source, last-validated date and result, purpose, assumptions and output. The example covers a monthly cohort retention analysis:

```python
"""
Analysis: Monthly Cohort Retention
Author: [Name]
Date: [Date]
Data Source: events table, users table
Last Validated: [Date] -- results matched dashboard within 2%

Purpose:
    Calculate monthly user retention cohorts based on first activity date.

Assumptions:
    - "Active" means at least one event in the month
    - Excludes test/internal accounts (user_type != 'internal')
    - Uses UTC dates throughout

Output:
    Cohort retention matrix with cohort_month rows and months_since_signup columns.
    Values are retention rates (0-100%).
"""
```